**I'm new to this. I thought Reclaim.ai for Claude was just about meetings, with nothing for to-do items. Is that so?**

It isn't. Reclaim.ai's tools for Claude, as shown in its Claude marketplace listing, include eight whose names refer to tasks. Three name Reclaim tasks directly: create_reclaim_task, delete_reclaim_task and search_reclaim_tasks. Two more are lookups by name, get_at_risk_tasks and get_suggested_tasks. The remaining three are start_task, stop_task and log_task. These sit alongside the meeting and event tools such as add_event and reschedule_event, and the listing also mentions blocking out time to get work done as one of the workflows that Reclaim.ai supports. The listing names these tools without describing each one in detail.